# How to Tune a Streaming Assistant for Claude Opus 5.6

Claude Opus 5.6 (`claude-opus-5-6`) targets long-running agentic coding and knowledge work. It takes the same thinking, effort and tool choice settings as Claude Opus 5.5, so those values can stay in your requests. What they produce differs, and these steps account for that.

## Step 1: Re-measure effort

Both models offer five effort levels with `medium` as the default. The amount of thinking behind a given level is not equal across the two. Begin at `medium`, then run your own tasks at several levels and compare.

## Step 2: Handle the wait for thinking summaries

With `display: "summarized"`, you receive summaries of the model's reasoning. Claude Opus 5.5 streams each one while it reasons. Claude Opus 5.6 delivers each summary once the reasoning has finished, and the remainder of the response streams as usual. During the thinking, an empty `thinking_delta` event arrives about once a second. Display a progress indicator for that period. If your client has an idle timeout, restart it on every event, including the empty ones.

## Step 3: Adjust working style through the prompt

Three tendencies of Claude Opus 5.6 respond to instructions:

- Given search or document tools, it might read more than Claude Opus 5.5, sometimes beyond what the task needs. Ask for focused research if the cost rises.
- Its writing is more concise, and in rare cases too terse for detailed work such as legal review. Ask for full detail there.
- In agentic coding, it might call tools before describing its plan. Ask for progress updates when users need the plan first.

Introduce the revised prompt in new conversations, which avoids editing earlier turns.